Storing data in cloud infrastructure under an organization's own control will become an option for eligible organizations, but only after the Anthropic offering behind it reaches general availability. Ahead of that, an individual can register interest at claude.com/form/enterprise-frontier-safeguards, and a company can already submit an application through the Verification Portal form at portal.anthropic.com/programs/efs-application. The offering, which bears on the data retention that the Cyber Verification Program (CVP) requires, is Enterprise Frontier Safeguards, or EFS.